**Q: What should stay out of a CLAUDE.md file?**

Four kinds of content, according to the update guidelines of the claude-md-improver skill in Anthropic's CLAUDE.md Management plugin:

1. Obvious code information, such as a sentence that restates what a class name already says.
2. Generic best practices, which are universal advice rather than project-specific.
3. One-off fixes, which won't recur and clutter the file.
4. Verbose explanations, where one concise line would carry the needed details.

The guidelines list these under the heading "What NOT to Add". The exclusions match their core principle that the context window is precious and every line must earn its place.